**What a rejected Azure request looks like in Claude Code**

Marek builds billing services and uses Claude through his employer's Azure account. One afternoon Claude Code prints this:

```text
Microsoft Foundry authentication failed · refresh your Foundry credential (ANTHROPIC_FOUNDRY_AUTH_TOKEN, ANTHROPIC_FOUNDRY_API_KEY, Azure sign-in for Entra, or your proxy token) and retry · if credentials are current, check access to the Foundry resource · API Error: 401 ...
```

Claude Code shows an error with this opening phrase when Microsoft Foundry returns either a 401 or a 403. It has two possible meanings: the Azure credential on the request was rejected, or the identity behind that credential has no access to the Foundry resource. Marek should refresh the credential he configured first, and check resource access if the credential turns out to be current. The hint in the middle varies with the setup, and versions before v2.1.273 showed a generic login message instead.